**New to plugins here. What's the first thing I do to get going with Claude for Manufacturing?**

There are two steps. First, install the Claude for Manufacturing plugin, which is available on Claude's Team and Enterprise plans. Then tell Claude, "Set us up." That short instruction is the starting point Anthropic gives in its changelog announcement. The plugin itself brings 17 skills and four connectors (Autodesk Fusion, Infor, Microsoft 365 and Oracle NetSuite), and it drafts quotes, quality reports and supplier requests from the systems your company already runs.